Cache hits that cover the tools and system prompt but stop at one spot in the message history can point to missing reasoning. On the Claude API, messages miss the prompt cache starting at a thinking block that was dropped or cleared and continuing through everything after it. The damage from stripping or dropping can be larger when blocks appear between tool calls, the pattern called interleaved thinking.